**I used "What's 2+2?" as my fixture for checking thinking-block binding on `claude-opus-5-6`. I changed the system prompt mid-session and nothing got flagged. Why?**

Your prompt was probably too easy. With adaptive thinking (`"type": "adaptive"`), `claude-opus-5-6` can skip thinking on an easy prompt, or on any given turn. The Claude API's prefix check verifies that the content before a thinking block hasn't changed, so a session without thinking blocks gives it nothing to check, and a clean result proves nothing.

Choose prompts that make the model reason, such as "How many positive integers below 500 have exactly 6 positive divisors?" Then have the test verify that the first response contains a `thinking` block. In Python:

```python
thinking_blocks = sum(block.type == "thinking" for block in response.content)
assert thinking_blocks > 0
```